**Q: I've used Anthropic's productivity plugin for a while and already have memory set up. My understanding is that running `/start` again won't repeat the whole memory setup. Correct?**

A: That's correct. The `start` skill runs its memory bootstrap workflow, in which Claude learns your workplace shorthand and writes the memory files, on the first run only. It recognizes a fresh setup by the absence of `CLAUDE.md` (working memory) and `memory/` (the deep memory directory), and its instruction for the bootstrap step reads: "Only do this if `CLAUDE.md` and `memory/` don't exist yet." In that case the bootstrap begins after the dashboard step. When memory is already initialized, the skill just opens the dashboard.